The Quick Diagnostic Steps checklist in the REST API common-errors reference of the partner-built Zoom plugin (anthropics/knowledge-work-plugins) lists seven steps for a failing Zoom API call, in this order:

1. Check the HTTP status code.
2. Read the error message.
3. Check the Zoom error code.
4. Verify authentication.
5. Check rate limits.
6. Test with Postman.
7. Check Zoom's status page at status.zoom.us.